An EFS workspace, meaning one with the Enterprise Frontier Safeguards beta turned on, must not receive protected health information (PHI). Two facts lie behind the rule on Claude Platform on AWS: EFS isn't a HIPAA-eligible service, and it falls outside the customer's Business Associate Agreement (BAA). Workloads that involve PHI belong in a separate organization, one where HIPAA readiness is turned on.